Microsoft AppSource is the first route for deploying the Claude for Microsoft 365 add-in when it is managed from the Enterprise Admin Console, both for Excel, PowerPoint, and Word and for Outlook. Outlook also needs Microsoft Graph admin consent. An admin who can't deploy from AppSource uses the manifest file for Excel, PowerPoint, Word, or Outlook. On either route, any manifest made for a third-party platform must be replaced, because it can hide "Log in".